The inbox-manager skill, part of Anthropic's Small Business plugin, covers the case of an email thread in which someone else at the business has already replied. Its triage rules tell Claude to leave that thread alone and note it. The stated reason is that replying underneath a colleague looks disorganized and undercuts the person who handled the matter.